**In what order do multiple Anthropic SDK middlewares run?**

*I'm passing three functions in `middleware=[...]` on the Python client. Which one touches the request first, and which one sees the response first?*

Registration order decides it. A middleware in the Anthropic SDK is a function that runs your code around an HTTP request, and each one wraps the one registered after it. Code placed ahead of `call_next(request)` is the "before" part, and code placed after that call is the "after" part.

```python
client = Anthropic(middleware=[first, second, third])
```

Here `first` runs its "before" code ahead of the others, and its "after" code runs last. The request travels from `first` to `second` to `third`, and the response comes back through `third`, then `second`, then `first`. So `third` sees the response earliest.